The demand-draft skill in the claude-for-legal litigation-legal plugin treats the drafted demand letter as an external deliverable, since it goes to the counterparty. For that reason the outgoing letter must not include this header:

```
PRIVILEGED & CONFIDENTIAL — ATTORNEY WORK PRODUCT — PREPARED AT THE DIRECTION OF COUNSEL
```

The intake file and the post-send checklist are internal work product, and both do carry the header.